A paid Claude subscriber who accesses their plan's services through a third-party tool can incur charges that they are responsible for paying. Such access is not guaranteed: Anthropic may permit it at its discretion, for certain tools, and for paid subscribers who have a particular feature enabled. Anthropic also keeps the right to count this activity against that feature instead of the subscription's limits. The feature is usage credits.